**Q: I assumed the tests for Claude Code's agents-md mod verify that a message appears in the transcript when `AGENTS.md` is loaded. Do they?**

They check the opposite. In `tests/register.test.ts`, which covers the default mode `claude-md-or-agents-md`, a project with `AGENTS.md` alone gets it as a project instruction file along with one debug-log line naming it, and nothing appears in the transcript. The same file checks two more loading cases. A project with a `CLAUDE.md` of its own is left to the engine without a walk, meaning the plugin does not search the ancestor directories. A failed walk leaves the context exactly as it was handed to the plugin.